`budget`, in a Create Deployment response from the Claude API's Managed Agents beta, is the spend ceiling stamped onto each session created from the deployment. It has `"type": "limit"` and a `max_list_cost` object with `amount` and `currency`. The amount is a string in cents, so the value below means $25.

```json
"budget": {
  "max_list_cost": {
    "amount": "2500",
    "currency": "USD"
  },
  "type": "limit"
}
```